Building a memory system for Claude Fable 5 starts with a place to write notes, and a Markdown file is enough. There the model records lessons from previous runs and refers back to them, a setup in which it performs particularly well. Existing history can supply the first entries. This prompt, with `[X]` replaced by the storage location, does that:

```text
Reflect on the previous sessions we've had together. Use subagents to identify core themes and lessons, and store them in [X]. Make sure you know to reference [X] for future use.
```